**Reading Slack ID names in Claude Tag SDK code**

Capitalization shows which SDK language a piece of Claude Tag API code (beta, Claude Enterprise only) is written for. A leading capital, as in `SlackChannelID` and `SlackWorkspaceID`, is the C# and Go form. A lowercase start with a final `ID`, as in `slackChannelID` and `slackWorkspaceID`, is PHP. A lowercase start with a final `Id`, as in `slackChannelId` and `slackWorkspaceId`, is Java. All of these map to the API's `slack_channel_id` and `slack_workspace_id`.